`generate_website` is the single tool named in the Claude marketplace listing for Website Generator by B12. The plugin, powered by B12, is presented as a way to build a website or web app using AI, and its Tools list contains just this one entry:

```
generate_website
```

No other tool appears under that heading for the plugin.